A language tutoring site shows Claude's reply as it arrives. Its .NET developer also wants the HTTP status code of that call, and worries that asking for it means decoding the incoming stream without help.

The Anthropic C# SDK handles both needs in one call. Prefixing a method call with `WithRawResponse` returns a raw response, which exposes the headers, status code and raw body. When the call is a streaming one, `Enumerate()` deserializes the raw response to an `IAsyncEnumerable`, a sequence that C# consumes with `await foreach`:

```csharp
using System;

var response = await client.WithRawResponse.Messages.CreateStreaming(parameters);
var statusCode = response.StatusCode;
await foreach (var item in response.Enumerate())
{
    Console.WriteLine(item);
}
```

Here `client` is an `AnthropicClient` and `parameters` holds the tutoring request. `Enumerate()` is the method for streaming raw responses, while non-streaming raw responses are converted with `Deserialize()`.